Developers looking for working Zoom Meeting SDK examples can pick an official Zoom repository by target. Headless Linux maps to `meetingsdk-headless-linux-sample`, Linux raw data to `meetingsdk-linux-raw-recording-sample`, and auth to `meetingsdk-auth-endpoint-sample`. React, Angular and Vue.js map to `meetingsdk-react-sample`, `meetingsdk-angular-sample` and `meetingsdk-vuejs-sample`. Plain web uses `meetingsdk-web-sample`, and web via npm uses `meetingsdk-web`. All eight live under github.com/zoom and appear in the Meeting SDK skill of the partner-built Zoom plugin in `anthropics/knowledge-work-plugins`.